On Monday morning the access log of a farm equipment dealer's prompt-review service was empty of real traffic, although employees were at their desks using Claude. The service had been crash-looping over the weekend.

What the developer saw is the circuit breaker in Inference hooks, a feature for Claude Enterprise organizations only. Anthropic normally calls the organization's AI security server for an allow or deny verdict on each governed request. Calls that yield no usable verdict, such as timeouts or non-200 statuses, are webhook failures. If such failures are sustained and attributable to the server, the breaker trips and enforcement stops. Anthropic ceases to contact the server for verdicts, and the organization's failure handling setting, which either blocks requests or lets them proceed without inspection, is applied to all of them. The developer should check that setting to learn what employees' requests did during the gap.